With budgets tight, a chief technology officer asks whether the careful warehouse design and pipeline checks her team maintains are still worth paying for now that an AI agent will write the queries.

According to Anthropic's article "How Anthropic enables self-service data analytics with Claude" (June 3, 2026), they are. The authors call strong data foundations the most important aspect of making analytics agents accurate. By data foundations they mean the data models, transforms, tests and tables in a data warehouse, along with the metadata describing them. Standard data engineering and data quality practices still apply, they say, naming dimensional modeling, shift-left testing, and freshness and completeness checks on critical pipelines. What changes is the end user of the data model, who is now an agent acting for people with varying data expertise.